From a shell, an organization's webhook endpoint can be fetched from the Claude API once `WEBHOOK_ENDPOINT_ID` holds the endpoint's ID and `ANTHROPIC_API_KEY` holds the key:

```bash
curl https://api.anthropic.com/v1/organizations/webhooks/$WEBHOOK_ENDPOINT_ID \
    -H 'anthropic-version: 2026-10-21' \
    -H 'anthropic-beta: webhooks-2026-10-07' \
    -H "Authorization: Bearer $ANTHROPIC_API_KEY"
```

Dropping the `anthropic-beta` line makes the request return `404`. This curl command invokes the beta operation Get Organization Webhook Endpoint, which organizations with HIPAA readiness enabled cannot use.